Dan, a platform engineer at a furniture retailer, notices that four product owners each keep a copy of the same spec-writing prompt in their notes and paste it into Claude whenever a request is approved.

Claude Academy's AI-native SDLC playbook treats running the prompt by hand as the first of three steps. The second is to codify it as an organization-level slash command. The third removes the manual start: acceptance of intent.md (the approved request) in the intent home becomes the trigger. A non-interactive job fires on the merge, runs the pass with the organization's policy skills loaded, and commits the resulting requirements and design spec, spec.md, as a pull request.

The CI/CD play in Stage 5: Deploy covers the plumbing Dan needs. After that, a product owner's first involvement with the spec is reviewing it.